**Running a TypeScript agent apart from filesystem settings**

Keeping a TypeScript agent away from user, project, and local filesystem settings takes an explicit choice in the Claude Agent SDK, because a `query()` call loads them by default. Isolation comes from passing an empty list in the call's options, written `settingSources: []`.

```typescript
import { query } from "@anthropic-ai/claude-agent-sdk";

const result = query({
  prompt: "Hello",
  options: { settingSources: [] }
});
```

This does not shut out every input. Some are not governed by `settingSources` and continue to be read with the empty list in place.